**What do I actually get when I add Hermoso Ads Reporting to Claude?**

The plugin from Hermoso AI comes with four items. One is a connection, also called Hermoso Ads Reporting, which connects to app.hermoso.ai. The other three are named components: `ads-report`, which pulls a performance report across your connected ad accounts; `campaign-analyst`, which turns recent campaign results into recommendations; and `site-analytics`, which reads your website analytics. The plugin is read-only, and using it requires a Hermoso account, which is free to start.